Connector skills can be unavailable in Claude Code's Desktop app and cloud sessions for certain organizations, among them those using customer-managed encryption keys. Cloud sessions lose all MCP skills when the organization has zero data retention, and enabling HIPAA removes support across the organization. When Claude Code runs on a cloud provider, an administrator's choice applies in place of these limits. Together they make up the compliance-setting restrictions on MCP skills.